A ceramicist has started selling mugs online and at weekend markets. Money arrives through Shopify and Square, expenses go on a card, and he has never had accounting software. He does not know where to begin.

The QuickBooks in Claude plugin, which Anthropic launched with Intuit on December 8, 2026, handles setup for people who are new to QuickBooks. It can walk him through creating an account in minutes. After that, it helps connect bank accounts and cards and bring in sales from systems like Shopify, PayPal, Stripe, and Square. For the ceramicist the order is simple: install the plugin from the Claude Marketplace, create the QuickBooks account with its guidance, connect his bank account and card, and then bring in his Shopify and Square sales. The plugin is available in the U.S.